A catering menu planner on the Claude Messages API does two clever things mid-chat. It flips Claude's reasoning mode depending on how hard each message looks, and it removes tools from the request once the client has picked a venue. Soon the cache stops paying off, and problems appear with the reasoning sent back from past turns.

Each trick causes its own trouble. Changing the thinking type, the `type` value in a setting such as `thinking={"type": "adaptive"}`, between requests makes cached messages miss. Separately, changing the system prompt, the tools or earlier messages can make later thinking blocks invalid. Those are the blocks in which Claude's reasoning comes back.

The planner should keep one thinking type for the whole conversation. Before altering its tool list or history, it should check the preserved thinking rules, which say which edits are safe.